A contracts manager hesitates before editing her team's settings. She worries that a value could be overwritten before she sees what it was or understands what it affects.

The `/commercial-legal:customize` skill, part of the commercial-legal plugin in Anthropic's claude-for-legal repository, sets a fixed order for changing the practice profile, the team's stored contract positions and preferences. It tells Claude to:

1. show the current value,
2. ask for the new value,
3. explain what changes downstream,
4. confirm, and
5. write the change to the config.

Writing comes last, so she sees the old value and the downstream effect before she confirms. The skill also tells Claude to handle one change at a time and not to re-ask the whole cold-start interview, the first-run setup conversation. It closes with: "Done. Your next output will reflect the change. Anything else?"